A veterinary clinic's appointment-planning agent runs Claude Sonnet 5.6 and has Claude Opus 5.6 review its plans, and those reviews run longer than anyone wants. The developer is unsure whether to ask for shorter notes or to enforce a number.

Claude's advisor tool (beta, header `advisor-tool-2026-03-01`) lets a faster executor model consult a stronger advisor model mid-generation, and it supports both controls. A line in the prompt is a soft request: it nudges the advisor toward brevity with no risk of cutting a thought in half, but the advisor can go past it. A `max_tokens` field on the `advisor_20260301` tool definition in the Messages API is a hard ceiling, the right pick when cost or latency needs a guaranteed bound.

If the clinic needs a firm limit, it sets `max_tokens`. If shorter notes are only a preference, it uses the prompt line. The two can also run together.